When a plant user says "all" or "same for everything," does that approve items they have not yet looked at? In the Claude for Manufacturing plugin it does not. Broad wording cannot carry a yes over to anything unseen, because what gets approved is only the specific item that was put in front of the person, details included. This boundary is one of the core rules in the plugin's shared file `approval-gates.md`, which every gated skill follows.